A developer looking for a Zoom App's client ID and client secret opens Zoom Marketplace, selects the Zoom App and goes to App Credentials, according to the Zoom Apps SDK reference in the partner-built Zoom plugin for Claude (knowledge-work-plugins repository). The two values found there fill the required `.env` keys `ZOOM_APP_CLIENT_ID` and `ZOOM_APP_CLIENT_SECRET`. One of them carries a handling rule in that reference: the value that must stay on the server side only is `ZOOM_APP_CLIENT_SECRET`.